A site reliability engineer sends Claude Code metrics over gRPC to port 4317, but his tracing tool listens for HTTP on port 4318 and wants its own token.

Claude Code's beta tracing has per-signal variables for this split. `OTEL_EXPORTER_OTLP_TRACES_PROTOCOL` (`grpc`, `http/json`, or `http/protobuf`) overrides `OTEL_EXPORTER_OTLP_PROTOCOL` for traces, and `OTEL_EXPORTER_OTLP_TRACES_ENDPOINT` overrides `OTEL_EXPORTER_OTLP_ENDPOINT`.

```bash
export CLAUDE_CODE_ENABLE_TELEMETRY=1
export CLAUDE_CODE_ENHANCED_TELEMETRY_BETA=1
export OTEL_TRACES_EXPORTER=otlp
export OTEL_EXPORTER_OTLP_TRACES_PROTOCOL=http/protobuf
export OTEL_EXPORTER_OTLP_TRACES_ENDPOINT=http://localhost:4318/v1/traces
export OTEL_EXPORTER_OTLP_TRACES_HEADERS="Authorization=Bearer token"
```

Headers behave differently from the other two settings. `OTEL_EXPORTER_OTLP_TRACES_HEADERS` is merged with `OTEL_EXPORTER_OTLP_HEADERS` instead of replacing it, so the general headers still take part in trace export. If his machine has managed settings, Claude Code may remove developer-set per-signal credentials and endpoints at startup.